**Can one script fire off several tool calls at once?**

*I'm pretty new to this. I need to look up budgets for a few employees, and I figured Claude would need a separate turn for each lookup. Can it do them together?*

It can with Programmatic Tool Calling (PTC), the Claude API feature where Claude writes code that calls your tools from the code execution environment. A single script can trigger several tool calls in one API response. In the Claude Cookbook's Python example (November 24, 2025), claude-sonnet-4-6 wrote:

```python
exceeded_ids = ['ENG001', 'ENG003', 'ENG007']
budget_tasks = [
    get_custom_budget({'user_id': emp_id})
    for emp_id in exceeded_ids
]
budget_results = await asyncio.gather(*budget_tasks)
```

That one `asyncio.gather` produced three `get_custom_budget` Tool Use blocks in the same message, and the message's stop reason was `tool_use`.